Two objects have to be in hand before a Claude Managed Agents session can run from TypeScript: an agent and an environment. The agent comes from `client.beta.agents.create`, and the environment comes from `client.beta.environments.create`. Code then hands a reference to the agent (such as `agent.id`) to the `agent` field, and `environment.id` to the `environment_id` field, of a third call, `client.beta.sessions.create`. Skipping straight to that last call does not work, since a session has nothing to reference until the agent has been created.